**Why a mid-run report should stay unpublished**

Suppose 12 of 40 eval cases have finished and the runner is still appending results. A report built at that moment gives the variant a score drawn from those 12 cases alone. In the claude-api skill's `/claude-api hillclimb` loop, the full viewer flags this as a partial `N/M cases` run, and the only sign in the lite report is the reduced number of cases. Both are unfit to share, so `build-report.mjs` or `build-report-lite.mjs` runs after the runner exits.